A recruiting tool's Claude API agent reads job postings by the hundred and needs old ones removed to stay within the context window. With automatic clearing on, it sheds a posting or two almost every turn, and the cached conversation is rewritten each time.

The mechanism is context editing, which clears old tool uses or thinking, and the setting to reach for is `clear_at_least`. It sets the minimum that a clear must remove. A clear that would remove less is skipped, so clearing happens only when it removes enough to be worth the cache write.

The developer should combine `clear_at_least` with a trigger set high enough that clears stay infrequent. The result is a few large batches in place of constant small trims. Tuned this way, context editing is still a means of making room in the window, not a savings lever.